The two severity levels of an eval health audit sort defects by what they do to an eval's conclusions. An eval here is the test suite that scores Claude models, prompts or configurations against each other. The first level holds defects likely to make the numbers actively misleading, such as a non-deterministic judge. The second level holds defects that add noise or limit generality without flipping conclusions. A report to the eval's owner presents first-level findings before second-level ones.